**Which Claude Tag setup tasks really need an Owner, and which can I hand off?**

Three tasks named for Owners alone are pairing Slack workspaces, editing channel name patterns, and changing which channels Claude can search.

Creating access bundles and binding them to scopes can be done by either an Owner or a Claude Tag admin. A bundle holds things such as the repositories, domains, credentials, and plugins Claude uses, and binding it to a scope, such as a channel, chooses where it applies. A Claude Tag admin is someone who holds the **Claude Tag Admin** permission, which an Owner can delegate on the Enterprise plan. One narrower case exists as well: a channel manager can create a bundle for a channel assigned to them.